Two identically configured agents can respond at different speeds if one calls the Claude API directly and the other goes through a cloud platform, or if they use different regions. Your client and network, rate limits, the time of day and traffic load affect the wait as well. None of these is changed by the API levers in Anthropic's latency optimization cookbook, which lists them as other factors that could be impacting Claude latency.